Claude for Enterprise and the Claude Platform are the two routes by which healthcare customers can access Claude. Anthropic names them under "Get started with Claude" on its healthcare solutions page, next to a link to pricing. The page presents Claude for healthcare work such as prior authorization, insurance claims appeals processing, patient messaging triage and ambient scribing for clinical documentation.